# Case Comparison: Three Teams, Three Quality Bars

Claude API cost levers come in two kinds. Free wins (prompt caching, input-token hygiene, loop hygiene, output-token hygiene, batch processing) reduce spend without reducing output quality. Tradeoffs (budgets, effort, model choice, multi-model architectures) give up intelligence for lower cost. What a team may do with each depends on how it checks its outputs.

**Team A has no check.** Its repository holds no eval, test suite, or outcome check for LLM calls. A smaller bill here could be a saving or a regression, and nothing distinguishes the two. The audit report says so prominently but does not stop. Free wins are still proposed, every tradeoff is labeled "needs an eval before applying", and the team is asked what outcome check it can provide.

**Team B reviews by hand.** A developer reads responses and judges them. That review is the only check, and it can gate a caching or batching change. It cannot clear a move to another model or a lower effort, so Team B's tradeoffs wait just as Team A's do.

**Team C has a partial eval.** The eval scores the nightly summarization job, while the interactive assistant, which shares the same API key, has no coverage. These are two traffic classes, meaning separate workloads that are profiled, ranked, and validated separately. An eval speaks only for the class it covers.

| Team and path | Free wins | Tradeoffs |
|---|---|---|
| A | Safe to propose | Need an eval |
| B | Gated by manual review | Need an eval |
| C, nightly job | Safe to propose | Testable against the eval |
| C, interactive path | Safe to propose | Need an eval |